Twelve fields summarize a trial at the start of the protocol. The first three identify it (Title, Short Title, Protocol Version and Date); the next three say what it tests (Study Description, Objectives, Endpoints); then come Study Population, Phase, Description of Sites and Description of Study Intervention(s); the last two cover time (Study Duration, Participant Duration). Arranged in a two-column Field | Content table, they make up the Synopsis, Section 1.1, which the clinical-trial-protocol skill in Anthropic's anthropics/healthcare GitHub repository has Claude write.